The policy-starter skill, from the ai-governance-legal plugin in Anthropic's claude-for-legal repository, tells Claude to read the team's practice profile every time before it drafts an AI usage policy. That profile lives at this path:

```
~/.claude/plugins/config/claude-for-legal/ai-governance-legal/CLAUDE.md
```

If the profile is unpopulated, the skill's instruction is to stop and direct the user to `/ai-governance-legal:cold-start-interview`, the plugin's first-run interview that learns the team's positions.